**Q: Suppose my first model streams two sentences before a fallback model takes over. Whose token count do those two sentences land in?**

Both. When you stream a request that uses server-side fallback, the beta feature (header `server-side-fallback-2026-07-01`) that lets the Claude API retry a refused request on another model, text written by the first model is counted in that model's output tokens and again in the fallback model's input tokens.

You can see each side in `usage.iterations`, which has one entry per attempt. The two sentences sit in `output_tokens` on the first model's entry and in `input_tokens` on the fallback model's entry. An attempt that declined partway through its output is billed, and each attempt uses the prices of the model that ran it.